Yuki is a platform engineer whose company already runs its workloads on OVHcloud. A sister team uses its own cloud account and wants its database to live there. Both teams want a relational database that someone else manages, and Yuki needs to know where it can run.

The aiven-postgresql skill, part of the Aiven plugin in the Claude marketplace, covers fully managed, open-source PostgreSQL on Aiven. Its description lists seven clouds: AWS, Google Cloud, Azure, DigitalOcean, OVHcloud, UpCloud and Oracle Cloud. It also covers running in the customer's own cloud account, an option the listing labels BYOC. Yuki's team finds OVHcloud on that list, and the sister team's wish to use its own account matches the BYOC option. The skill comes with the plugin, alongside aiven-getting-started and a connector to mcp.aiven.live.